**Host checklist, please: what does a machine need before a self-hosted Managed Agents worker can mount memory stores?**

Three things matter on the host:

- **A POSIX operating system.** Only Linux and macOS are supported.
- **Preferably a case-sensitive filesystem.** This is recommended rather than required.
- **A `/mnt/memory` directory owned by the worker's user**, created before the worker starts:

```bash
sudo mkdir -p /mnt/memory && sudo chown "$USER" /mnt/memory
```

Create only that parent directory, because the worker makes each store's subdirectory itself and refuses the work item if the path already exists. The worker must be `EnvironmentWorker` from the Python, TypeScript or Go SDK; the `ant` CLI worker doesn't mount stores. The feature isn't available on Claude Platform on AWS or Claude Models on Google Cloud (Anthropic managed).